A team lead at a game studio wants to email whoever last changed one of the studio's MCP servers. His habit has been to post in the company chat and wait for someone to own up.

The Get Connector endpoint of the Claude API, `GET /v1/organizations/connectors/{connector_id}`, returns that information. In its example response, `created_by` and `updated_by` are objects of this shape:

```json
"updated_by": {
  "email_address": "email_address",
  "name": "name",
  "type": "user_actor",
  "user_id": "user_id"
}
```

The same response shows `directory_connector` as an object of `"type": "directory_connector"` with `id`, `description`, `directory_url`, `name` and `url`; it is set exactly when `installation_source` is `directory`.

The call requires the header `anthropic-beta: ce-connectors-2026-09-16`. The Connectors API is in beta and open to Claude Enterprise organizations only, excluding Claude Platform (Claude Console) organizations and those with HIPAA readiness enabled.